`custom-columns` output from `kubectl get sandboxclaims` gives a table of sandboxes in a Kubernetes deployment of self-hosted Claude Managed Agents, with each sandbox's session and creation time. It is the first step in copying `/workspace` files during a restore. Replace `cma` with the environment's namespace.

```bash
kubectl -n cma get sandboxclaims -o 'custom-columns=NAME:.metadata.name,SESSION:.metadata.labels.anthropic\.com/session-id,SANDBOX:.status.sandbox.name,CREATED:.metadata.creationTimestamp'
```

The sandbox name is in the `SANDBOX` column. Google Kubernetes Engine (GKE) is the exception: query `sandboxes` in place of `sandboxclaims` and read the name from `NAME`.